After a planning conversation, an events coordinator at a conservation trust has a clear idea of how his gala registration process should change. Monday is coming, though, and he has nothing in hand to start with: no wording to type and no setup instructions.

He can continue the conversation in Claude.ai and ask Claude for implementation materials. A prompt for this reads: "Based on the workflow improvement I've defined, create the specific materials I need to implement this: example prompts I'll use, any template files I should have, specific MCP connections to set up, and a step-by-step guide I can follow."

MCP connections link Claude to tools such as Google Drive or Gmail. From this request he receives example prompts he can use right away, helpful template files, instructions for connecting tools, and a guide that walks him through setup.